When a supported Claude model writes a paragraph, a summary or a reply, that output is marked as AI-generated content. The feature behind this marking is Anthropic's text watermark. Its scope is described in terms of supported Claude models, so a developer who wants to know whether a given model's text carries it should check Anthropic's published list of covered models and platforms.